**How Safety Cases reach your reviewers**

Reviewers can receive Safety Cases in your bucket, along with Transcripts, in a form they can read. If nothing is copied to your storage, the remaining path for Safety Cases is the Safety Cases API, and it works only when your organization has access to it. For an Enterprise Frontier Safeguards workspace (beta, Claude Platform), the optional setting behind this choice is **Safety Case and Transcript storage**. It can stay at **Not copied to your storage** at first and be pointed at your bucket afterward.